**Adding nonprofit data for a whole team**

The program officers at a community foundation keep asking Priya, who owns their organization's Claude Team account, for a way to look up grantee organizations without leaving the chat. She wants to handle the request at the organization level.

What she needs is the Candid connector, a beta integration that gives Claude access to Candid's database of 1.9M+ nonprofits and foundations. On Team and Enterprise plans, an organization owner sets it up in four steps:

1. Navigate to Admin settings > Connectors.
2. Select Browse connectors.
3. Search for and select Candid.
4. Select Add to your team.

This route runs through Admin settings and belongs to organization owners. Individual users follow a different path, through Settings > Connectors. Basic search is free on paid plans, though some advanced features may require additional authentication.